Refresh data is the Claude Data feature that intelligently re-queries a dashboard's data based on a specified interval and user access patterns. Dashboards in Claude Data don't refresh on a schedule. Claude refreshes a dashboard's data when someone opens the dashboard and the data is due for a refresh. Each chart shows when its data was last refreshed.